**Client-side validation for the thinking budget**

*I want to catch bad extended thinking configs before they hit the Claude API. What range should my check allow?*

Test two bounds on `budget_tokens`, the fixed budget that extended thinking uses. The floor is 1,024, and 1,024 itself passes. The ceiling, when interleaved thinking (thinking after tool results) isn't in effect, is `max_tokens`, and that comparison is strict: a budget matching `max_tokens` exactly is refused just like a larger one.

With `max_tokens` at 5000 and no interleaving, 1024 and 4999 both fall in range, while 1023 and 5000 don't. Violating either bound produces a 400 `invalid_request_error`. If the interleaved thinking beta is working on your model, the ceiling becomes the model's context window size instead, and the 1,024 floor still applies.